Priya runs a six-person data engineering team and has a nagging sense that next quarter won't fit the people she has. She wants a structured look at how much work her team is carrying and how busy everyone will be in the months ahead.

The capacity-plan skill in the Operations plugin, published in Anthropic's knowledge-work-plugins GitHub repository, is built for this. It plans resource capacity through workload analysis and utilization forecasting, where utilization means the share of a person's working hours that is allocated. Priya invokes it as a slash command and follows it with a team or project scope, the argument the skill expects:

```
/capacity-plan data engineering team
```

The plugin is primarily designed for Cowork, Anthropic's agentic desktop application, and also works in Claude Code.